**Stopping repeated auto mode blocks on routine work**

When Claude Code's auto mode classifier blocks the same ordinary action again and again, such as a deploy to an isolated staging namespace, approving it by hand every time isn't necessary. Write an English sentence saying the action is fine and add it to `autoMode.allow`, or describe the infrastructure you trust in `autoMode.environment`. Put these in `~/.claude/settings.json`, because project settings are ignored for this block, and keep `"$defaults"` in each list. For a first draft of `environment` based on recent sessions and your project, run `/auto-mode-setup`.